A recruiting platform's engineer is drafting a template for reporting results from tuning Claude-powered features: a job title normalizer, a skills tagger and a posting rewriter. Each divided its eval cases differently, so one headline format will not fit all three.

In eval hill-climbing, the reported result follows the split chosen for the run:

- **Train and test (the normal case):** the headline is the test-score delta, baseline versus winner. The normalizer uses this.
- **No split:** the delta is taken over the whole set and labeled **directional**. The tagger, which scored on all of its cases, carries that label.
- **Optional three-way split:** the held-back test slice is run at the end, on baseline and winner only. The rewriter's other variants are not run on it.

Here baseline means the starting version of the codebase, and winner means the version being handed back.